A plant controller has exports from purchasing, the shop floor, shipping and maintenance, and wants to know which columns tie them together. The `data-consolidate` skill in the Claude for Manufacturing plugin answers with six join keys, the identifiers that should be common across a plant's systems:

1. Part number
2. Production work order number
3. Sales order number
4. Lot / batch number
5. Asset ID
6. Supplier ID / vendor number

According to the skill's join-keys reference, everything the consolidated dataset is built around hangs off one of these six. The consolidated dataset is the single dataset the plugin joins out of the systems and exports a plant already has, so these are the columns the controller should look for in each file.